**Writing a parameterized prompt template in Python**

When an instruction template on a Model Context Protocol (MCP) server must change with user input, such as a document ID, three steps handle it in Python. Describe each argument with `Field(description=...)`, insert the value into the text through an f-string, and return that text inside a list as a `base.UserMessage`. Together these steps form a function decorated with `@mcp.prompt`.

```python
from mcp.server.fastmcp.prompts import base

@mcp.prompt(name="format", description="Rewrites the contents of the document in Markdown format.")
def format_document(doc_id: str = Field(description="Id of the document to format")) -> list[base.Message]:
    prompt = f"Reformat the document with id {doc_id} using markdown syntax."
    return [base.UserMessage(prompt)]
```